**Timeline of one analytics request under Anthropic's warehouse skill**

The skeleton of Anthropic's main warehouse skill, published June 3, 2026 in "How Anthropic enables self-service data analytics with Claude", lays out what Claude should do from the arrival of a question to the final answer. Its Quick Start Workflow and its analysis best practices combine into this sequence.

**On arrival.** Claude screens for red flags: restricted or PII requests, gated domains and high-stakes asks needing extra validation. Out-of-scope requests are escalated here.

**Before any query.** The ask is clarified by time period, segment and the business decision it informs. Claude checks whether an existing dashboard covers it, then identifies a data source, with governed or aggregated tables preferred.

**During analysis.** The query runs with the required filters. The best practices ask Claude to make denominators clear, weigh sample bias, and show its filters, inclusions, exclusions and data freshness.

**Before the final answer.** A SQL-reviewer sub-agent is spawned for every query; the skill marks this adversarial review as mandatory. Blocking findings send the work back to be fixed and re-reviewed, and Claude may not certify its own SQL.

**At delivery.** The insights show their methodology, connect to business impact, and distinguish observations from interpretations.

**On the last line.** A provenance footer closes every answer with five fields. Source states whether the result came from the semantic layer, a governed table or raw exploration. Confidence gives a tier. Reviewed names the reviewer and round number. Freshness gives the max date in the data, and Owner identifies the owning team.